Some legal inquiries are unsuited to a templated reply, and the time to notice this is before a draft exists. For that purpose Claude is directed to test each situation against escalation triggers, meaning conditions that rule out a templated response. One list is universal. Five more are tied to a category: data subject requests, discovery holds, vendor questions, NDA requests, and subpoenas or legal process. The check is Step 3, "Check Escalation Triggers", in the legal-response skill of Anthropic's Legal Productivity Plugin.